**Sweep result on the Claude API: neither flat nor steep. Now what?**

That is a mixed curve: some tasks flipped outcome between `output_config.effort` settings. List those tasks by name, because they are the candidates for two targeted levers.

One is re-running failures at higher effort. Run everything at a low setting and repeat only the failures at a higher one. It needs a usable failure signal such as tests or a validator, and you should price in the checker and the doubled wall-clock time on failures.

The other is varying effort between user turns, raising it only for turns that need it. Use the per-message form of effort where it's accepted, since it keeps the cached prefix, and validate the result on your eval.